Claude had found concert tickets for Devon and reached the checkout page. He planned to take over, type his card number and security code himself, and assumed those fields would be invisible to Claude.

That assumption isn't safe. The page was open in Claude's cloud browser, a browser on Anthropic's servers that is in beta and rolling out gradually on Pro, Max, and Ultra plans. After Devon selects "Take control," Claude can't use the browser, but it can see what he enters. Anthropic tries to hide four kinds of entry from Claude: passwords, card numbers, card security codes, and one-time codes. Whether hiding works depends on how the website is built, and Anthropic tells users not to rely on it. Devon should decide whether to type his card details on the basis that Claude may see them.